**A year of sensor readings, a handful of outliers**

A tool that returns a year of sensor readings delivers far more data than a question about outliers requires. With standard tool use on the Claude API, the whole response would enter Claude's context. A script written by Claude can take the response inside the code execution container, keep the outlying values, and pass back just those as its final output. Filtering bulky results at that stage, ahead of the context window, is what programmatic tool calling makes possible.